**Q: I need roughly 200k tokens in a single response. Which Claude setup gets me there, and is Opus 5.6 an option?**

A: Claude Opus 5.6 tops out at 128K output tokens on the synchronous Messages API, short of your target. A higher ceiling of up to 300k output tokens exists as a beta on the Message Batches API, enabled with this header:

```text
output-300k-2026-03-24
```

The models that support it are Claude Opus 5.5, Opus 5, Opus 4.8, Opus 4.7, Opus 4.6, Sonnet 5.5, Sonnet 5, Sonnet 4.6 and Haiku 5.5. Claude Opus 5.6 is absent from that list. A 200k-token response therefore means a batch request to one of those nine models with the beta header.